Consistency is Kenji's job. He looks after the design system at a grocery delivery company, and his worry about AI-made screens is that they will be produced with no background on the project or its rules. He asks which commands an assistant has for gathering that background.

In the Claude marketplace, the Wonder plugin (a canvas on which Claude creates and edits designs as real code) lists six context and information tools. Two have "info" in their names: `get_basic_info` and `get_wonder_info`. Two begin with "get_design": `get_design_context` and `get_design_guidelines`. The remaining two are `get_additional_context` and `get_skills`. All six start with `get_`. Wonder's listing also says that Claude can inspect existing designs, components, variables and documentation on the canvas, and that users can bring their product context onto it. Kenji can note these six names when he evaluates the plugin.